**Telling classic and new-experience projects apart**

A Claude Enterprise integration may notice that some project IDs from the Compliance API begin with `chan_` and others with `claude_proj_`. The first form belongs to the new projects experience, in which Claude coordinates work in one ongoing conversation, and the second to classic projects that bundle chats. Branching on that prefix is the wrong approach, because the IDs are meant to be opaque. The field to check is `is_coordinated`, where `false` means classic and `true` means new experience.